**Decision guide: where the anthropics/claude-plugins-community README sends you**

The GitHub repository anthropics/claude-plugins-community mirrors the marketplace of community-contributed plugins for Claude Cowork and Claude Code. It is deprecated. Its README gives a different destination for each of the following goals.

**You wrote a plugin and want to submit it.** Use clau.de/plugin-directory-submission. Do not open a pull request against the repository, because all changes come from Anthropic's internal review pipeline and direct pull requests are closed automatically.

**You work in Claude Cowork.** The README's usage instructions say to install plugins from claude.com/plugins.

**You work in Claude Code.** The README shows how to add the marketplace and then install a plugin by name:

```bash
claude plugin marketplace add anthropics/claude-plugins-community
claude plugin install <plugin-name>@claude-community
```

Weigh these commands against the deprecation, since plugins installed from this marketplace may stop loading.

**You want to know what checks a listed plugin went through.** The README states that each plugin listed in the repository was submitted via claude.ai, passed automated security scanning and received approval for distribution.

**You want plugins that Anthropic maintains.** The related repository for those is anthropics/claude-plugins-official.

**You want plugins aimed at a particular role.** The README links to anthropics/knowledge-work-plugins, which it describes as "role-specific knowledge-work plugins."